Upper-year students keep telling Aisha that her Contracts professor has pet topics and favorite tricks. She leads a study group and would rather have evidence than hallway rumor.

The exam-forecast skill, in the law-student plugin of Anthropic's claude-for-legal repository, reads the past exams she shares. Its template has a part titled "Professor hobby horses to watch" for recurring topics and trap patterns. A topic entry records that it appeared in [M of N] past exams, and the sample entry notes a weighting of 3-5x its syllabus share. A trap entry describes the trick, for example "hides jurisdictional issue in otherwise-clean facts".

The template then lists "Topics covered this semester but rarely tested", with the instruction "don't skip, but don't over-weight". Aisha's group gets both lists: what the professor returns to, and what still needs review without taking over the schedule.